`PR Steward can't be enabled right now: billing setup is temporarily unavailable` is a message that can appear on the **Claude Ship** page, https://claude.ai/admin-settings/claude-ship, while you set up PR Steward. PR Steward is the Claude Code feature that watches GitHub pull requests. The message describes a temporary condition, and the step to take is to try again in a few minutes.